Organizations that start Claude Code on SSH hosts through a corporate launcher can still let Claude Desktop users continue host-saved sessions on Amazon Bedrock, provided both ends are configured. On the host, Claude Code's managed settings name the launcher. On the device, `claudeCodeProcessWrapperEnabled` is `true`. A launcher that finds Claude Code on its own and is missing from the host's managed settings doesn't get `/resume` on Amazon Bedrock.